**Switching a PHP Claude stream to `->beta->messages`: is it a one-word edit?**

*Question from a team lead:* We want to stream through `->beta->messages` in the Anthropic PHP SDK. I told my team the loop and the accumulator code can stay untouched. Correct?

*Answer:* Two parts of that code change. First, `MessageAccumulator`, the helper that builds a finished message from stream events, must come from the beta factory method in place of `forMessages()`:

```php
use Anthropic\Lib\Streaming\MessageAccumulator;

$accumulator = MessageAccumulator::forBetaMessages();
```

Second, a beta stream's event and delta classes are the `Beta`-prefixed ones in the `Anthropic\Beta\Messages` namespace. Any `use` lines and `instanceof` checks that name classes from `Anthropic\Messages`, such as `RawContentBlockDeltaEvent` and `TextDelta`, need their beta counterparts.